**My understanding is that AI assistants made in Base44 are general chatbots that know nothing about our company. Correct?**

That is mistaken. The Claude Marketplace listing for Base44, the app-building platform powered by Claude, describes internal AI assistants as AI tools built for specific team needs, and it says each one works on your own internal data. It gives three examples: a policy Q&A bot, a pre-call briefer and a contract generator. Each is aimed at a particular job that a team has. A policy Q&A bot built in Base44 would therefore work from your organization's internal data, and so would the briefer and the contract generator.